A leftover `[PLACEHOLDER]` marker in the ip-legal practice profile means the profile has not been configured yet. The profile, stored at `~/.claude/plugins/config/claude-for-legal/ip-legal/CLAUDE.md`, is the first thing Claude is instructed to read before triaging an infringement question. On finding the marker, Claude is to halt and point the user to this command:

```
/ip-legal:cold-start-interview
```

This check is step one of the infringement-triage skill, which ships in the ip-legal plugin of Anthropic's claude-for-legal GitHub repository.